Two moments trigger the hooks in the Claude marketplace plugin for Pact and PactFlow contract testing: the start of a session, handled by SessionStart, and the point after a tool call, handled by PostToolUse. Alongside those hooks sits a piece that runs on the user's own computer, called Smartbear. All three belong to the Swagger Contract Testing plugin.